Cyera integrates with Claude Enterprise through the Claude Compliance API, giving security teams visibility into conversations, files, and user activity. Every interaction is analyzed through OmniDLP and enriched with Cyera's 95%-precision data classification and risk scoring. This helps teams identify sensitive data exposure, detect risky or unsanctioned behavior, and maintain audit-ready oversight. Deployment takes minutes, and customers get started by contacting their Cyera sales rep.